**Post-incident review: a retry loop that could not succeed**

*Setting (illustrative).* A support agent ran on Claude Fable 5.2, a model with preserved thinking, where each `thinking` block is bound to the system prompt, tools and messages before it. Requests sent the `thinking-binding-controls-2026-08-01` beta header, set `thinking.block_binding.prefix_mismatch_behavior` to `"error"`, and passed through a partner cloud's proxy.

*What happened.* A release began trimming old turns. Long conversations then failed with this 400:

```text
messages.7.content.0: Invalid `signature` in `thinking` block. The block is bound to a different conversation. Remove the block, or set `thinking.block_binding.prefix_mismatch_behavior` to "drop_block". Content that preceded this block when it was created is missing from this request, starting at `messages.2`.
```

*Mistake one: resending.* The client's wrapper retried the identical body five times. The Messages API rejects such a request before producing any output, and the same body fails the same way each time.

*Mistake two: trusting a missing header.* The on-call engineer looked for `anthropic-thinking-prefix-mismatch`, found nothing, and ruled out a prefix break. That header is unpublished, and its absence means only that no diagnosis arrived. A partner cloud's proxy is not guaranteed to forward it. Even when delivered, it gives the kind, pattern and changed path only for blocks that your own organization created, and just the bare fact for others.

*What solved it.* The error text holds the same diagnosis for code that never sees headers. Its last sentence named `messages.2`, the first changed path, which led to the trimming code. That sentence varies with the kind of edit and is sometimes absent, so the team now logs the whole message and does not match on its ending.

*Actions.* This 400 was excluded from retries, and the trimming was reverted.